Writing design notes for a new Zoom integration, an architect named Fatima wants to cite the public specifications that Zoom's sign-in follows, so her engineers can read the originals.

The OAuth flows guide in the Zoom plugin for Claude, part of Anthropic's knowledge-work-plugins repository, says Zoom OAuth follows three RFCs and links each one:

- RFC 6749, the OAuth 2.0 Authorization Framework: https://datatracker.ietf.org/doc/html/rfc6749
- RFC 7636, PKCE (Proof Key for Code Exchange): https://datatracker.ietf.org/doc/html/rfc7636
- RFC 8628, the Device Authorization Grant: https://datatracker.ietf.org/doc/html/rfc8628

Fatima can route each document to the right team. Everyone starts with RFC 6749. Engineers on User OAuth, where the guide lists PKCE as optional, add RFC 7636. Those building Zoom's Device Flow for TVs and kiosks add RFC 8628.